**My Claude Message Batch says `ended`. Does that mean everything worked, and am I billed for anything that didn't?**

A `processing_status` of `ended` tells you only that every request has finished. A Message Batch on the Claude API returns one result per request, failures included, and each result's `type` reports the outcome:

- `succeeded`: Claude replied.
- `errored`: the request ran into an error.
- `expired`: the 24 hours ran out before Claude got the request.
- `canceled`: you canceled the batch before Claude got the request.

Go through the results and read `type` on each one to find the failures. Requests that end up errored, expired, or canceled aren't charged. Also check that a `succeeded` result's `stop_reason` isn't `"refusal"`, since declined requests are reported as `succeeded`.